**Fixed and scaling parts of the Claude button**

The Claude button (sign-in and Linked billing for Claude Platform OAuth, currently a beta that can change) ties its height, padding, corner radius, logo and logo gap to its font size. Two parts are exempt: the 1-pixel border and the focus outline. The CSS shows the difference in its units:

```css
min-height: calc(40em / 14);                    /* scales */
border: 1px solid var(--claude-button-border);  /* fixed */
outline: 2px solid var(--claude-button-text);   /* fixed, on :focus-visible */
```